**"Transport error" versus "Private or internal IP"**

"Transport error" is a **Test connection** result in Claude Enterprise Inference hooks that covers failed DNS resolution, a failed TLS handshake, a failed connection, and a hostname that resolves to a private address. "Private or internal IP" is a separate result about the URL's host as written: a private or internal IP address, an IPv6 address, or `localhost`. Its fix is a publicly routable host for the AI security server.